**Q: What did Fable 5.1 build in Canva Code?**

A rhythm game, according to a customer testimonial on Anthropic's Claude Platform page. The customer said that in Canva Code, Claude Fable 5.1 built the game with real music and with on-beat gameplay matched to the level it generated. The testimonial called this "something no other model we tested delivered," a comparison limited to the models that customer tried. The same speaker named writing as the standout quality of Fable 5.1 and reported preferring its writing and output in blind tests against Fable 5.